**Q: I wrote off the Opus line as too expensive a while ago. Did Claude Opus 4.5 change anything, and what kind of work was it aimed at?**

Price was part of the announcement. Anthropic launched Claude Opus 4.5 on November 24, 2025 at a more accessible price point than previous Opus models. It was positioned for complex specialized tasks, professional software engineering, and advanced agents, and it brought step-change improvements in vision, coding, and computer use. One concrete comparison came on January 5, 2026, when Anthropic retired Claude Opus 3 and recommended Claude Opus 4.5 as the upgrade, citing significantly improved intelligence at a third of the cost.